**Claude kicked me out on my laptop and phone right after my account migrated to our Enterprise workspace. How do I get back in?**

That sign-out is expected. In a Claude Enterprise domain claim, you're signed out on all your devices when a move finishes or your personal account closes.

From now on you sign in through your organization's single sign-on (SSO) provider. Go to claude.ai, sign in with your work email, and you'll be redirected to your company's login page. If you chose "Bring what you can," the data that moved will be in the organization's workspace.

If sign-in fails, you may not be set up in your company's identity provider yet, so contact your IT admin for help.